# Questions and Answers: When Auto-Resume in the Ruby SDK Doesn't Finish a Turn

`BetaAutoResumeMiddleware` is a beta middleware in the Anthropic Ruby SDK that sends extra requests to complete a turn that stopped early. Message threads, also in beta, keep a conversation on the server and resume their turns within the middleware's limits.

**I wrapped the middleware in my own middleware. Why has my thread stopped resuming?**
It has to be added to `middleware` directly. When another middleware wraps it, threads do not resume and tool runners ignore its limits.

**Does it cover batches or token counting?**
No. Batches, `count_tokens` and requests that set `thread` themselves are outside its reach. Pass `resumption-2026-10-08` in `betas` if one of them needs that beta.

**Is every early stop resumed?**
The API doesn't resume every request. One with a small `max_tokens` is an example. If a request that resumes the turn fails, your call raises its error.

**Where is the text that was cut off?**
A block that was cut off in a turn that wasn't resumed is in `incomplete_content`. It is not in `content`.

**Why is `parsed_output` nil?**
`parsed_output`, the parsed result of a structured output, looks only at `content`. For an answer that remains cut off it is `nil`, except when a complete text block comes just before the cut-off block.

**My thread call included a file. What does a retry need?**
Leave the file open and don't modify it. The thread rewinds files when resumption is on. When resumption is off, rewind them yourself, or they go out empty. For input from a pipe, read the data into a string beforehand, since pipes can't be rewound.